**Q: My Claude Code scheduled task republishes its artifact fine on the nightly run, but not when my deploy script fires it. I assumed the trigger made no difference?**

In Accept edits mode it does. Claude can publish or republish an artifact without asking only in runs started by the task's schedule or by **Run now**, and only under certain conditions, such as the artifact not being shared publicly. A run started by an API trigger, like your deploy script's HTTP POST, or by a GitHub trigger falls outside that allowance: Claude either asks first or can't make the change.

Open the run from the task's detail page to answer any waiting prompt. These rules don't apply in auto mode, and cloud scheduled tasks are in research preview.